**Auto memory in self-hosted environments**

Auto memory is off by default for Claude Code sessions in self-hosted environments (public beta on Team and Enterprise plans), outside Claude Tag sessions. Put instructions that should carry across sessions in the `CLAUDE.md` of the runner image or the repository. Auto memory's default storage location is under `projects/`, a directory that the runner's snapshot of the host's `~/.claude/` leaves out. Memory files placed there aren't seeded into sessions and don't turn auto memory on.